**Where does the Google login actually happen?**

*New admin here, writing a help page for our staff. When someone clicks the button on the "Sign in with Google Cloud" screen in Claude Desktop, do they type their password into the Claude window?*

No, the login takes place in their browser. This screen belongs to in-app Google sign-in, which Claude Desktop on 3P offers with Google Cloud's Agent Platform (formerly Vertex AI) when `inferenceVertexOAuthClientId` and `inferenceVertexOAuthClientSecret` are both set. Clicking the button on the **Sign in with Google Cloud** page opens the system browser, which shows a standard Google consent flow. While the user completes it, the app listens on a loopback address, meaning an address on the same computer, to receive the redirect from Google.